**`injected_credential_id`, `cascade_trigger_credential_id` and `rule_id`**

`injected_credential_id` gives a Claude Tag Bundle credential's `id` on its `ccr_agent_proxy_rule_created` or `ccr_agent_proxy_rule_updated` event. `cascade_trigger_credential_id` gives that `id` on `ccr_agent_proxy_rule_deleted` when the credential was deleted with the Claude Tag API (beta, Claude Enterprise only). `rule_id` gives a domain entry's `id` on any `ccr_agent_proxy_rule_` event in the Activity Feed that concerns that entry.